**`document.source` and its variants**

`items.initial_events.user_message.content.document.source` describes the source of the data for a document in a deployment's initial user message. It is a read-only nested object in the `anthropic_beta_deployments` data source, which belongs to the Anthropic Terraform provider. Four variants are nested beneath it, each of type Attributes: `base64`, `file`, `text` and `url`.

```text
items.initial_events.user_message.content.document.source.base64
items.initial_events.user_message.content.document.source.file
items.initial_events.user_message.content.document.source.text
items.initial_events.user_message.content.document.source.url
```